After a new key went live, a telehealth scheduler's throttling middleware crashed while reading the remaining-requests value from a response that lacked it.

The Claude Tag API (beta, for Claude Enterprise organizations) adds three headers only after it has checked a request against its read or change budget:

- `anthropic-ratelimit-requests-limit`
- `anthropic-ratelimit-requests-remaining`
- `anthropic-ratelimit-requests-reset`

Past that check they appear on any status and describe the budget that was checked. A request turned away earlier has none of the three. That happens when the key, scope, or headers are wrong. It also happens when the organization doesn't have the API, where every request returns `404`, and when the organization isn't enabled for changes or has a restricted compliance configuration, which produces an access error.

The middleware should treat the headers as optional, and their absence here is a reason to inspect the new key's scope.